**Finding the value that attaches a memory store to a session**

Attaching a Claude memory store to a session on Amazon Bedrock calls for the store's unique identifier, a string like `memstore_01Wf3kQ8tZxB2mVr7HcJ4aNd`. Such strings match the regular expression `^memstore_(local_)?[0-9A-Za-z]{24}$`, in which the `local_` part is optional and 24 alphanumeric characters follow. To look one up, call the beta List Memory Stores (Amazon Bedrock) endpoint and read the `id` field of the item you want.